# Worked example: a streamed refusal from claude-opus-5-5 that yields a continuation token

An application streams a Messages API request to claude-opus-5-5 on the Claude API with the beta `fallback-credit-2026-07-01`. That model supports fallback credit, the beta feature in which a refusal's token is redeemed by a retry on a fallback model. Suppose the request reads nothing from the cache, and the response is refused after some text and one client `tool_use` block.

**Does a token exist?** The request is not in a batch and doesn't enable `resumption`. No tool call failed to match the schema before the refusal, and the category has no extra conditions. The remaining requirement is a cache read or continuable output, and the partial output satisfies it. Had any condition failed, `fallback_credit_token` and `fallback_has_prefill_claim` would both be `null`.

**Where does it appear?** The application reads the two fields from the final `message_delta` event of the stream.

**What is it worth?** Since it rests on partial output only, the token allows continuation and credits nothing.

**What goes back?** The refused `content` is pure model output, with the refusal's explanation kept apart in `stop_details.explanation`. The application first drops the `tool_use` block, since it has no `tool_result`. Second, it looks for a `fallback` block from a prior server-side fallback, which it would drop or else keep by sending a `server-side-fallback` beta. There is none. The `text` block is now last, so the third step trims its trailing whitespace.

**How does the retry proceed?** The output didn't end with a server or MCP tool result, so thinking doesn't stay on and the text resumes directly. Should this retry also be refused, it may return a fresh token.